**Quick audit question: list every EFS role that can destroy something for good in my S3 bucket.**

Four of the seven IAM roles in Enterprise Frontier Safeguards (EFS, in beta) customer-owned storage can delete permanently, and each is confined to its own area:

| Role name ends in | What it can permanently delete |
| --- | --- |
| `media-erasure` | Object versions under `media/` |
| `verify` | Test objects and their versions under `verify/` |
| `transcripts` | Versions of Transcripts under `transcripts/` |
| `review` | Safety Cases, summaries and Safety Notices |

For `media-erasure` and `verify`, the permissions also cover the same prefixes under `safeguards-data/`. The `maintenance` role doesn't belong on this list. It can add delete markers to objects under `slab/`, `media/` and `slab-manifest/`, but it never removes an object version.